**Q: So I pasted my new server into the Claude for Desktop config, flipped back to the app, which was open the whole time, and nothing changed. Isn't editing the file enough?**

Editing alone doesn't finish the setup. After adding a Model Context Protocol (MCP) server under the `mcpServers` key of `claude_desktop_config.json`, you have two steps left: save the file, and restart Claude for Desktop. Since your app stayed open, the restart is the step that you still need, and it's worth confirming that your editor saved the change too. If nothing appears after that, review the entry itself, because the MCP UI elements show up only when at least one server is properly configured. For example, a `cwd` value must be an absolute path to the project directory.